**AP2 (Agent Payments Protocol)**

AP2, the Agent Payments Protocol, is an open protocol for agent-driven commerce. It defines mandates, namely a Checkout Mandate and a Payment Mandate, which are tamper-evident, cryptographically signed digital objects. A mandate proves that a user authorized a payment, and together the mandates form an auditable chain. The Claude Cookbook's fraud-review agent for Claude Managed Agents verifies AP2 mandates because the payments it reviews are initiated by agents.